# Timeline: Claude Model Retirements from February 2026 Onward

Arranged by retirement date, the recent history of Claude models on Anthropic-operated platforms (the Claude API, Claude Platform on AWS, Claude Models on Google Cloud (Anthropic managed), and Microsoft Foundry) runs as follows. A deprecated model still works but is no longer recommended; a retired model is unavailable and requests to it fail.

**February 19, 2026.** Two Claude 3-generation models retired together: `claude-3-7-sonnet-20250219`, deprecated on October 28, 2025, and `claude-3-5-haiku-20241022`, deprecated on December 19, 2025. The same day, `claude-3-haiku-20240307` was deprecated.

**April 20, 2026.** `claude-3-haiku-20240307` retired.

**June 15, 2026.** `claude-opus-4-20250514` and `claude-sonnet-4-20250514` retired, both having been deprecated on April 14, 2026.

**August 5, 2026.** `claude-opus-4-1-20250805` retired after its June 5, 2026 deprecation.

**November 30, 2026.** `claude-sonnet-4-5-20250929` retired after its September 30, 2026 deprecation.

**January 22, 2027.** This is the retirement date for `claude-opus-4-5-20251101`, deprecated on November 23, 2026. On Microsoft Foundry, Azure subscriptions that sent it requests before January 22, 2027 have until February 22, 2027.

**To be announced.** `claude-mythos-preview` was deprecated on June 9, 2026, and its retirement date has not been published.

Behind this cadence is capacity: Anthropic currently deprecates and retires models to ensure capacity for new releases. Anthropic names the costs openly. Users who value a specific model must migrate, researchers lose access for ongoing and comparative studies, and retirement introduces safety- and model welfare-related risks. As mitigation, Anthropic has committed to long-term preservation of model weights, and it hopes to make past models publicly available again at some point.